A portfolio manager asks Tomás, a junior analyst, why his note builds years of forecasts when he could simply look at what similar stocks trade for.

The valuation reference of the initiating-coverage skill, in the equity-research plugin of Anthropic's financial-services repository, gives him an answer. Discounted Cash Flow (DCF) analysis values a company on the present value of its projected future cash flows. According to the reference, DCF is considered the most theoretically sound valuation method, because it is based on fundamental value creation. Trading comparables, which value a company by how similar public companies are valued, reflect current market sentiment and relative valuation. To carry out the DCF, Tomás projects free cash flows, estimates a terminal value and discounts both back to the present.